Copywriter Beatriz drafted a three-page product story and a playful web address for a fitness-studio connector, expecting to tidy both after launch. The Listing step of the Claude Connectors Directory developer portal, which holds the public-facing text, sets limits she needs first:

* server name: up to 100 characters
* one-liner: up to 200 characters
* description: up to 2,000 characters
* categories: one to five

The same step at claude.ai/directory/manage asks for the documentation URL, privacy policy URL, support contact, icon, and the URL slug, which is the part of the address that identifies the listing page.

The slug is permanent once published. Beatriz trims the story to under 2,000 characters and swaps the joke for the studio's product name before the listing goes live.